A department chair in the social sciences doubts that an AI assistant could handle the volume of questions a busy course produces. She wants an example from her own field with actual numbers.

One appears in Anthropic's case study on Praxis AI, a company that uses Claude in Amazon Bedrock to build digital twins of professors. These twins are virtual teaching assistants that students can reach at any hour. At one university, which the case study does not name, a social sciences professor's digital twin answered 2,000 student questions per week. The case study says this led to an average grade increase from a C to a B. The chair can cite the weekly question count for volume and the grade change for outcome, both from a single professor's twin.